**Q: The Python poller gives me a `work` object. Which fields map to which container variables?**

Three variables come from the claimed work item in Claude Managed Agents (beta): `ANTHROPIC_WORK_ID` from `work.id`, `ANTHROPIC_SESSION_ID` from `work.data.id`, and `ANTHROPIC_WORK_SECRET` from `work.secret or ""`. Two come from the host: `ANTHROPIC_ENVIRONMENT_ID`, and `ANTHROPIC_BASE_URL` only when it is set there.

```python
import asyncio
import os

SANDBOX_ENV = (
    "ANTHROPIC_ENVIRONMENT_ID",
    "ANTHROPIC_WORK_ID",
    "ANTHROPIC_SESSION_ID",
    "ANTHROPIC_WORK_SECRET",
    "ANTHROPIC_BASE_URL",
)

async def launch_container(work) -> None:
    env = os.environ | {
        "ANTHROPIC_WORK_ID": work.id,
        "ANTHROPIC_SESSION_ID": work.data.id,
        "ANTHROPIC_WORK_SECRET": work.secret or "",
    }
    forward = [arg for name in SANDBOX_ENV for arg in ("-e", name)]
    launcher = await asyncio.create_subprocess_exec(
        "docker", "run", "--rm", "--detach", *forward, "your-image", env=env
    )
    await launcher.wait()
```

The `-e` flags forward only those five names into the self-hosted sandbox. Your own launcher can replace `docker run`.